Lucía's weather assistant sends Claude a system prompt, a tool definition and a thinking setting along with the user's message. She measures that whole request on api.anthropic.com and wants to know how much of the payload to rewrite for other clouds.

Almost none of it changes. Anthropic's Token Count API examples for Google Cloud (Anthropic managed), Google Cloud (Google managed) and Microsoft Foundry send the same body fields as the api.anthropic.com example: `messages`, `model`, `system`, `thinking` and `tools`.

```json
{
  "messages": [{"content": "Hello, world", "role": "user"}],
  "model": "claude-opus-5-5",
  "system": [{"text": "Today's date is 2024-06-01.", "type": "text"}],
  "thinking": {"type": "adaptive"},
  "tools": [{
    "name": "name",
    "input_schema": {
      "type": "object",
      "properties": {"location": {"type": "string"}},
      "required": ["location"]
    }
  }]
}
```

Here `system` is an array of text blocks, and each tool has a `name` and an `input_schema`. The Google managed request adds one field, `"anthropic_version": "2026-10-21"`. The API counts tokens without creating a Message.